Lena, an operations analyst, maintains a weekly status tool that she built with Claude and turned into a desktop app. She changes its layout often and worries about reinstalling it after each tweak. She also wants to know whether the app's calls to Claude are free.

With "Install as app," the beta feature in Claude for Mac and Windows that turns a Claude artifact into a desktop app, each app updates automatically when the underlying artifact is edited. Lena edits the artifact, and the installed app follows. Each app can also use Claude and her connectors. Anthropic says this simplifies building and maintaining apps for both knowledge workers and developers.

On the question of cost, requests the app makes to Claude count toward the usage limits of her plan. A tool that calls Claude often draws on those limits each time.